**When `ANTHROPIC_WORKSPACE_ID` is needed**

`ANTHROPIC_WORKSPACE_ID` matters when the federation rule for a Claude Platform MCP tunnel (research preview, programmatic access) is scoped to a workspace other than the organization's default. In that case, export it before running the setup component:

```bash
export ANTHROPIC_WORKSPACE_ID=wrkspc_...
docker compose run --rm setup
```

Left out, the setup component uses the default workspace. Whichever workspace applies is also where an auto-created tunnel is made.